A manufacturing engineer keeps a clone of the plant's plugin code and commits small changes now and then. He worries that the shop's hourly rates might end up in a commit, and he would like to keep them in a local file.

With the Claude for Manufacturing plugin, the rates are not in the repository. Nothing in the plugin writes rates to a file in the repo, and no skill reads one from it. For a plant that prefers a local file for the environment-variable route, `.gitignore` covers `.env`, so such a file can be used. He can keep variables such as `MFG_LABOR_RATE` and `MFG_BURDEN_RATE` in `.env` for the environment his Claude session runs in. Environment variables are the plugin's stricter route for rates and take precedence whenever they are set.